**Planning a time-to-first-token benchmark of Claude's two prompt cache lifetimes. Which one should I expect to win?**

Expect a tie. On the Claude API, the 5-minute cache and the 1-hour cache (`"ttl": "1h"` in `cache_control`) behave the same with respect to latency, so neither is the faster tier. The improvement in time-to-first-token that caching brings is generally seen for long documents.

What the lifetime changes is how long an entry stays available. If latency matters and your follow-up prompts might arrive more than 5 minutes apart, the extra-cost 1-hour cache lets those late requests still hit. A benchmark with a 10-minute pause between calls would be comparing a miss with a hit, which measures expiry and not the speed of either cache.